# Support thread: "Extra inputs are not permitted" after following the error's advice

**Question.** My classifier runs on `claude-haiku-5-5` via the Claude Messages API. I got "The block is bound to a different conversation", added `block_binding` with `"drop_block"`, and now the error ends `block_binding: Extra inputs are not permitted`. What happened?

**Reply.** That ending has two possible causes. Either the beta header `anthropic-beta: thinking-binding-controls-2026-08-01` didn't arrive, perhaps stripped by a proxy or library, or thinking is off. What is your thinking `type`?

**Question.** It's `"between_tools"`.

**Reply.** That counts as off, like `"disabled"`. `"drop_block"` needs `"adaptive"`, and switching would enable thinking and add output tokens. Take the invalid thinking out yourself. The original error means the block failed the prefix check: content before it changed after Claude produced it. Delete the block the error names plus every later `thinking` and `redacted_thinking` block, or the error will just name the next invalid one. Keep everything else, resend, and never restore what you removed.

**Question.** The error named `messages.1`, but index 1 in my array is a `role: "system"` message with no thinking. The assistant turn is index 2.

**Reply.** The error folds a system message into the one before it, and does the same for two consecutive messages with the same role, so its position can be lower than your index. An `input_transformations` entry's `path` counts each message separately. For a history like yours, don't translate positions. Remove every thinking block, as this Python does:

```python
THINKING = {"thinking", "redacted_thinking"}
for m in messages:
    if isinstance(m["content"], list):
        m["content"] = [b for b in m["content"] if b["type"] not in THINKING]
```